When a change to a project's Model Context Protocol (MCP) server definitions doesn't show up in Claude Code, timing is the first thing to rule out. The definitions are loaded as a session begins, which means you must exit and start again for edits to `.mcp.json` to apply. A formatting mistake is the next suspect, since Claude Code passes over any malformed entry. The parse warning identifying the faulty field appears in the output of `claude mcp list`.